# Design note: run options for a Claude Code GitHub Action workflow

**Context.** A repository runs v1 of the Claude Code GitHub Action. This note records where its run options live.

**Baseline arguments.** Command-line options for Claude Code go in the step's `claude_args` input, where several flags fit in one string. The baseline sets a turn limit, a model and an MCP (Model Context Protocol) configuration together:

```yaml
claude_args: "--max-turns 5 --model claude-sonnet-5 --mcp-config /path/to/config.json"
```

**Tool pre-approval.** The action offers two places to approve tools ahead of a run:

1. *A flag.* `--allowedTools` in `claude_args` takes a comma-separated list of tools. Reviewers should accept `--allowed-tools` as well, since it is an alias for the same argument.
2. *Settings.* For built-in tools, a `permissions.allow` rule in the `settings` input does the pre-approving. That input accepts Claude Code settings as an inline JSON string or as a path to a settings JSON file.

The flag keeps the list on the same line as the other arguments. The settings route suits a workflow that already passes Claude Code settings to the step. This repository has no settings to pass, so it uses the flag.

**Diagnostics.** The baseline leaves out `--debug`. When someone investigates a run, they append `--debug` to `claude_args` to enable debug output.